**Q: A user hit their limit in Claude for Government right before a deadline. Can I unblock them now? I don't see an option for it.**

The action is **Reset usage limits**, in the **…** menu on the user's card on the **Users** page. It clears what they have used of both the 5-hour and the 7-day spend limits, so they can continue working immediately. Their usage still shows on the **Analytics** page afterward.

Two conditions apply. The action appears only while the **Let organizations manage their own seat tiers** setting is on, and a tenant administrator can change that setting, so ask one if the item is missing. You also cannot reset limits for users who are on Anthropic-managed tiers.